Each night a script at a bicycle rental shop produces receipts, and each morning Ingrid, who maintains it, double-clicks the files to see whether they really are PDFs. A few lines of Python can do a basic version of that check. The receipts come from Anthropic's `pdf` skill, a beta Claude Skills feature called through the Anthropic Python SDK. The Claude Cookbook notebook "Introduction to Claude Skills" (October 2025) opens the downloaded file in binary mode, reads the first 5 bytes and compares them with `b"%PDF-"`. Below, `file_path` is the location of the downloaded file:

```python
with open(file_path, "rb") as f:
    header = f.read(5)
    if header == b"%PDF-":
        print(f"PDF file is valid: {file_path}")
    else:
        print(f"File may not be a valid PDF: {file_path}")
```

This is basic validation that looks only at the header bytes. A mismatch means the file may not be a valid PDF.